"Run the script" leaves out which script, which flags and which machine. A runbook step that supplies them might tell the reader to run this command from the ops server:

```
python sync.py --prod --dry-run
```

The vague version is rejected as a step and the exact version accepted in the first tip of the `/runbook` skill, from Anthropic's Operations plugin. That tip tells runbook writers to be "painfully specific".